The `tools` array of `client.beta.agents.create` can hold the built-in toolset of Claude Managed Agents (beta) and an MCP (Model Context Protocol) toolset side by side. This TypeScript example enables built-in tools by default, turns `web_fetch` and `web_search` off, and adds the tools of `my-tools`. Under the `auto` permission policy a call can pause for approval; answer `deny` when nobody is watching the run.

```typescript
const agent = await client.beta.agents.create({
  name: "MCP Agent",
  model: "claude-opus-5-6",
  mcp_servers: [
    { type: "url", name: "my-tools", url: "https://my-mcp-server.example.com/sse" },
  ],
  tools: [
    {
      type: "agent_toolset_20260401",
      default_config: { enabled: true, permission_policy: { type: "auto" } },
      configs: [
        { name: "web_fetch", enabled: false },
        { name: "web_search", enabled: false },
      ],
    },
    { type: "mcp_toolset", mcp_server_name: "my-tools" },
  ],
});
```